**Three at most**

Three is the largest number of active holders allowed for one particular role in a Claude for Government organization. An organization can therefore share its highest organization role between a few people, but a fourth active holder would exceed the limit. The role with this cap is Primary Owner, the one that adds control over the Primary Owner role itself, and over a Primary Owner's seat tier, to an Owner's abilities.